**`maxEffortLevel`**

`maxEffortLevel` is a Claude Code setting that places a cap on the effort level. When several scopes set it, the lowest cap applies. A lower cap is honored from any scope, the `--settings` flag included, even if the managed settings that Claude Code applies define a higher one. That makes the key an exception to the rule that an organization's managed settings override all others. The behavior requires Claude Code v2.1.267 or later.